**Design note: why the AI learning partner is a coach**

The Claude Academy course AI Fluency for Students asks students to configure Claude, or another AI assistant, as a tutor. This note sets out the reasoning.

**The role.** The course uses a sports comparison: AI should be a coach or tutor, not a substitute player. A substitute takes the field in the student's place, whereas a coach challenges and supports the person who is playing. Under this arrangement the student remains in the driver's seat. The aim is to use AI in ways that strengthen knowledge and critical thinking skills and do not weaken them.

**The cost.** The course is direct about the trade-off. Genuine learning with AI takes more effort than a shortcut does.

**The return.** That harder path builds real understanding, capability and confidence, which serve students in exams, in interviews and in their careers.

**The constraint.** The course applies four ideas, the 4Ds, to learning: Delegation, Description, Discernment and Diligence. The last one sets a standard for submitted work. Diligence for a student means following academic policies while keeping the ability to explain, apply and stand behind everything submitted. The standard does not relax because AI helped.

The role and the constraint fit together. Consider a student who submits a proof that an assistant wrote and who cannot explain its third step. That student fails the Diligence standard. A second student, who reached the proof through an assistant's hints and questions, did the reasoning personally and is in a position to explain it, although that student still has to follow academic policy.